The Zoom Team Chat API is the user-level messaging interface, in which messages appear as sent by the authenticated user. The Team Chat skill of the partner-built Zoom plugin for Claude lists five key features for it: sending messages to channels or as direct messages, listing a user's channels with metadata, creating public or private channels programmatically, replying to specific messages in threads, and editing or deleting messages.